**How to start a privacy triage with the privacy-legal plugin**

These steps cover the use-case-triage skill of the privacy-legal plugin in Anthropic's anthropics/claude-for-legal repository.

1. **Check that the request fits.** The skill is meant for questions like "does this need a PIA" (a privacy impact assessment), "triage this feature", "privacy check on X" and "is this okay from a privacy perspective". It also fits when you describe a new data processing activity, product feature or vendor relationship.

2. **Invoke it** with a description of the activity or feature:

```
/privacy-legal:use-case-triage "New feature that uses behavioral data to personalize content recommendations"
```

3. **Expect the configuration to be read first.** The skill directs Claude always to read `~/.claude/plugins/config/claude-for-legal/privacy-legal/CLAUDE.md` before triaging. The PIA trigger criteria, regulatory footprint and privacy policy commitments in that file are authoritative, since generic privacy law reasoning cannot stand in for what your company has actually committed to.

4. **Choose a path if the profile is not set up.** When the file is missing or contains `[PLACEHOLDER]`, you can run `/privacy-legal:cold-start-interview`, which takes 2 minutes. You can instead say "provisional" to get a triage against generic defaults: US jurisdiction, middle risk appetite, lawyer role, no playbook. Every output then carries the tag `[PROVISIONAL — configure your profile for tailored output]`.

5. **Name the matter if asked.** Matter workspaces are off by default for in-house users, and practice-level context is used. If they are enabled with no active matter, run `/privacy-legal:matter-workspace switch <slug>` or say `practice-level`. The skill loads the active matter's `matter.md`, saves outputs in that matter's folder, and bars Claude from reading another matter's files unless `Cross-matter context` is `on`.